Claude classifies support tickets from their content, context and nuance rather than from strict ontological structures (rigid schemes of categories and relations). That helps with complex, unstructured text, where traditional machine learning often struggles and needs extensive feature engineering. It also helps with ambiguous or outlier tickets, which traditional systems frequently misclassify or default to a catch-all category. The potential result is fewer misrouted or unclassified tickets requiring manual intervention.